**PR Steward and Claude Tag bundle credentials**

PR Steward has a switch of its own under **Where it applies** on each Claude Tag bundle. A bundle is a named set of access, such as connectors and allowed domains, that you create in Claude Tag. PR Steward gets a bundle's credentials only when that switch is on. To change it, open the bundle from the **Bundles** tab under **Claude's access** in **Organization settings > Claude Tag** on claude.ai.